An analyst at a news-monitoring service tracks usage for a pipeline that condenses articles. The week after the team moved it to Anthropic's newer small model, the token counts in her report went up even though the articles were no longer than before. She wonders whether something is being sent twice.

A rise like this is expected. Anthropic tells developers moving code from Claude Haiku 4.5 to Claude Haiku 5.5 to "Expect the same text to use more tokens." Tokens are the units in which the model counts text, and Claude Haiku 5.5 is priced per million of them.

She rechecks any limits and forecasts that were based on Claude Haiku 4.5 token counts, including which prompts now exceed 100K tokens, where the higher price applies. Anthropic says that Claude Haiku 5.5 costs on average around 75% less to run than Claude Haiku 4.5.